Accuracy went from 60 percent to 98 percent when one company dropped retrieval-augmented generation (RAG), in which relevant material is retrieved and passed to a model, and loaded its content directly into Claude's newly released 200K context window, the space for input that the model reads at once. The figure is Nicole Hedley's, from Anthropic's case study on Headstart, the company she co-founded. In her words, they "ripped out the entire RAG and just put it in the context window instead and it went from 60 percent accuracy to 98. It was quicker, cheaper, better, everything."